Looking at his team's telemetry, IT administrator Ruslan notices the same Claude Desktop connector appearing under two different labels, and he suspects a bug in his pipeline.

The difference is intended. In Claude Code's OpenTelemetry event `claude_code.tool_decision`, the `tool_source` attribute gives a tool's provenance. The value `"sdk_host_builtin_mcp"` marks a server that Claude Desktop provides in-process, but only in a session that Claude Desktop owns.

Ownership has two conditions. Claude Desktop must have started the session from one of its own entrypoints, `claude-desktop`, `claude-desktop-3p` or `local-agent`, and the session must not be a nested child. Nested sessions, including sessions that Claude Code itself spawns, report those same servers as `"mcp"`.

A filter on `"sdk_host_builtin_mcp"` alone therefore misses the connector's calls from nested sessions. Ruslan's report needs both values to cover them.